# Worked Example: Reporting Browser Downloads to Claude

An executor (the program that runs browser toolset calls for Claude) reports downloads through `state_changes` entries in a `browser_state` block, which sits inside a non-error `tool_result` sent to the Claude Messages API. This example follows three downloads over two calls.

**Call 1.** A large archive begins downloading and is still in progress when the call returns. The link redirected, so the executor reports the final post-redirect address and assigns its own identifier:

```json
[{"type": "download_started", "download_id": "dl-1",
  "url": "https://cdn.example.com/archive.zip"}]
```

**Call 2.** The archive finishes, a small CSV both starts and finishes, and a third download is cancelled:

```json
[
  {"type": "download_completed", "download_id": "dl-1",
   "url": "https://cdn.example.com/archive.zip",
   "size_bytes": 5242880, "path": "/downloads/archive.zip"},
  {"type": "download_completed", "download_id": "dl-2",
   "url": "https://example.com/rates.csv", "size_bytes": 912},
  {"type": "download_failed", "download_id": "dl-3",
   "url": "https://example.com/video.mp4", "error": "Cancelled"}
]
```

The archive keeps `dl-1`, because a `download_id` stays stable across the changes that describe one download, and a completion reuses the ID of its `download_started`.

The CSV has no `download_started` at all. One result may hold at most one state change per `download_id`, so a download that finishes within the call that started it appears directly as `download_completed`.

Both `size_bytes` and `path` are optional on a completion. The `path` says where the executor saved the file on its own filesystem, and it is included only when another tool in the same environment can read the file there. In this example that holds for the archive and not for the CSV.

Cancellation uses the same type as failure. `download_failed` covers both, and its `error` detail is optional, supplied when the executor knows the cause.